**Code review: a Python summarizer for Claude Compliance API activities**

This function turns one item from the `data` array of `GET /v1/compliance/activities` into a line of text.

```python
def summarize(a):
    t = a.get("type")
    if t == "org_user_invite_accepted":
        if not a.get("rbac_group_ids"):
            return "invite carried no groups"
    if t == "org_user_shares_retained":
        ids = (a.get("claude_project_ids", []) + a.get("claude_chat_ids", [])
               + a.get("plugin_ids", []) + a.get("skill_ids", []))
        return f"{len(ids)} resources still shared"
    if t == "org_user_trusted_devices_revoked":
        return f"fully revoked for {a['user_id']}"
```

**First branch.** The message claims too much. On an accepted invite, `rbac_group_ids` lists the RBAC groups the user was added to, as confirmed by the group service. It is absent when the invite carried no groups, but also on older rows written before this was recorded. "No groups recorded" is accurate, and `invite_id` should be printed to identify the invite.

**Second branch.** This activity reports the shares kept after a member left or was removed. Summing the lists undercounts, since the four together stop at the first 50 resources. Use `resource_count` for distinct resources and `share_count` for shares, one per audience. Both are counted only up to the same fixed limit, so prefix them with "at least" when `truncated` is true. That flag is set when the lists omit resources or the counts hit their limit.

**Third branch.** This activity means an organization admin revoked a member's trusted devices and signed the member out of all active sessions. Check `completed` before saying "fully". False records an attempt that revoked the credentials counted in `devices_revoked_count` and `sessions_revoked_count` but failed before finishing.